**Comparing Admin API coverage on AWS and Google Cloud**

The Claude Admin API is partly available on two cloud platforms: Claude Platform on AWS and Claude Models on Google Cloud (Anthropic managed). On either one, you send requests to the platform's base URL with the platform's credentials. Google Cloud uses its organization-level base URL.

| Endpoints | AWS | Google Cloud |
| --- | --- | --- |
| `/v1/organizations/workspaces` (create, get, list, update, archive) | Yes | Yes |
| `/v1/organizations/external_keys` | Register, get, list, update, delete | Create, get, list, update, delete |
| Telemetry destinations | Yes | Yes |
| `/v1/organizations/analytics/usage` (beta) | Yes | Yes |
| `/v1/organizations/analytics/cost` (beta) | Yes | Yes |
| `/v1/organizations/compliance_settings` (get, update) | Yes | Not listed |
| `/v1/organizations/usage_report/messages` (legacy) | No | Yes |
| `GET /v1/organizations/rate_limits` | No | Yes |
| `GET /v1/organizations/workspaces/{workspace_id}/rate_limits` | No | Yes |

External keys serve customer-managed encryption keys (CMEK). On AWS, attaching such a key to a workspace is what validates it. On Google Cloud, verifying and attaching a key follows the CMEK setup for Google Cloud KMS, and telemetry destinations are how OpenTelemetry traces reach your observability platform.

A tool meant for both clouds can share its logic for workspaces, telemetry destinations and the two beta analytics endpoints, which belong to the Usage and Cost Analytics API. Compliance settings need an AWS-only branch. Rate limit reads and the legacy message usage report need a Google Cloud branch.